**Worked example: a model update that keeps its settings (Python SDK)**

A team runs an agent on Claude Managed Agents (beta) and wants to move it to `claude-opus-5-6`. The agent's `model` field holds more than an ID. It can also carry `effort`, `speed` and `inference_geo`, and an update to a new model overwrites the entire value. Whatever the update leaves out is reset.

The team first retrieves the agent and finds an effort level and an inference geo pin of `"us"`. They consider what an update with only the ID would do:

- `effort`: a default level for the new model would apply if the model takes one, possibly different from its Messages API default.
- `speed`: it would be `"standard"`. This agent doesn't use `"fast"`, which runs the model in fast mode at premium prices, so omitting it is fine.
- `inference_geo`: the agent would lose the pin that fixes where inference runs. If it listed other agents with the same pin, the API would answer with a 400 error instead.

They choose effort again, beginning from the level recommended for the new model, settle on `"medium"` for this example, and resend the pin. Here `agent` is the retrieved agent:

```python
updated_agent = client.beta.agents.update(
    agent.id,
    version=agent.version,
    model={
        "id": "claude-opus-5-6",
        "effort": "medium",
        "inference_geo": "us",
    },
)

print(updated_agent.model)
```

Should the object contain a setting that the new model doesn't support, the API returns a 400 error and the agent stays unchanged.